At a video-editing software company, two Claude projects run side by side: a captioning feature sold to customers and a research helper used only by employees. A developer wants control over safety data for both and assumes that one setup covers them.

Claude Platform treats them as separate paths. Enterprise Frontier Safeguards (EFS) keeps safety data in a bucket you or a customer holds, and offering it to customers (in beta) concerns your customers' traffic, such as the captioning feature. For your own team's work, such as the research helper, you get EFS for your internal organization.

The terms that the company accepted also matter. If it accepted only the zero data retention (ZDR) terms and not the EFS terms, it follows the User profiles guide instead of the setup for offering EFS to customers.